# Worked example: explaining three shifts in Claude for Government usage figures

An owner compares an organization's **Analytics** page in the Claude for Government Admin Console with notes taken in October 2026 and finds three differences. Each one traces to a November 2026 release.

**October's active user count has fallen.** The notes say 120 active users, and the page now shows 104 for the same period. Release 2026.11.03.1 changed the count on the Analytics page and in the Organization Analytics connector so that a member is counted only when Claude answered at least one of their requests in the period. Members who opened Claude Desktop without sending a message dropped out. Past periods are counted the same way, which is why an old month can show a new number.

**Some usage moved from Claude Code to Claude Desktop.** Release 2026.11.10.1 changed the **By product** table, again on both the page and the connector, to count Claude Desktop's automatic chat titles and similar background requests under Claude Desktop and not under Claude Code. Unlike the active user change, this one was not applied backward: earlier usage kept its original product. A range that spans the release therefore mixes the two attributions.

**The spend alert reads differently.** Release 2026.11.10.1 changed spend alerts, both the banner and the email, to say how much credit is left instead of how much was used. It also added a note beside the credit balance on the organization's **Billing** and **Analytics** pages. Starting 30 days before credit expires, the note states how much expires and when.

The owner restates October's active users as 104 and marks the release in the product trend.